A bakery owner's sales graph had upright bars when it covered eight products. After she added a ninth, the bars ran sideways, and she wants to know why. Her dashboard uses `createBarChart(canvasId, labels, data, options = {})` from the `/build-dashboard` skill in the data plugin of Anthropic's knowledge-work-plugins repository. The function picks its orientation in two lines:

```javascript
const isHorizontal = options.horizontal || labels.length > 8;
```

```javascript
indexAxis: isHorizontal ? 'y' : 'x',
```

The chart turns horizontal when `options.horizontal` is set or when there are more than 8 labels. It does so by setting the Chart.js `indexAxis` option to `'y'` in place of `'x'`. Eight products keep the bars vertical, and nine cross the threshold. For a short list that she still wants sideways, she can pass `{ horizontal: true }` as the `options` argument.